# Code Review: A Shell Script That Lists Models Under Workspace Rate Limits

The script under review calls the Claude API's List Workspace Rate Limits endpoint and prints model names with `jq`.

```bash
curl "https://api.anthropic.com/v1/organizations/workspaces/$WORKSPACE_ID/rate_limits?limit=5" \
    -H 'anthropic-version: 2026-10-21' \
    -H "Authorization: Bearer $ANTHROPIC_API_KEY" \
  | jq -r '.data[].models[]'
```

**Request shape: approved.** The URL and the bearer token in `Authorization` are correct for the Claude API. The `anthropic-version` header is optional, and `2026-10-21` can stay.

**Iterating over `models`: needs a fix.** The field is an array only for model groups. Whenever `group.type` is anything other than `"model_group"`, `models` is `null`, and the `jq` filter cannot iterate over it. The script wants only model groups, so it should ask for them with `group_type=model_group`. The other accepted values of that optional filter are `batch`, `files`, `skills`, `token_count` and `web_search`.

**Pagination: needs a fix.** With `limit=5` the result may be truncated, and the script never reads `next_page`. One remedy is a loop that passes the opaque `next_page` cursor as the `page` query parameter until it comes back `null`. The simpler remedy is to drop `limit` so that one page holds everything.

**Reusing the output: a caution.** The printed names include aliases, and they cover only models this workspace has access to. The list from one workspace shouldn't be assumed to hold for another.

Revised version:

```bash
curl "https://api.anthropic.com/v1/organizations/workspaces/$WORKSPACE_ID/rate_limits?group_type=model_group" \
    -H 'anthropic-version: 2026-10-21' \
    -H "Authorization: Bearer $ANTHROPIC_API_KEY" \
  | jq -r '.data[].models[]'
```

This still covers only groups with a workspace-level override unless `include_inherited=true` is added.